Nadia runs internal communications at a logistics firm. Every quarter she pastes the finance team's results into slides, and every quarter people at the company-wide meeting stop paying attention by slide six. She wants something that moves and tells the story quickly.

Claude Motion suits this job. It takes content a person already has and turns it into a short animation. An explainer for an all-hands meeting is one typical use, alongside an animated chart for a board deck or a product walkthrough for customer onboarding. The feature is in beta on Team and Enterprise plans, and Nadia's company has a Team plan, where it is on by default.

She attaches the report in a Claude chat and writes, "Turn this quarterly report into a 30-second explainer for our all-hands." Claude builds an animation that plays like a short video.